A data team manager, Aisha, keeps copying rows out of an internal catalog tool and pasting them into Slack so Claude can answer questions about them. The tool already has an MCP server, and she wants Claude to reach it directly.

Claude Tag can be given an MCP server in two ways. The first is to add the server as a connector. The second is to ship it in a plugin, a package that can be attached for use in channels. The `.mcp.json` file goes in the plugin next to its `.claude-plugin/plugin.json`:

```text
.claude-plugin/plugin.json
.mcp.json
```

After that, the plugin has to be attached, and then the credential the server needs has to be added. Placing `.mcp.json` in an ordinary granted repository isn't a third option, because Claude Tag doesn't load a repository's `.mcp.json`.